The held-out check is step 6 of Route A in the Binder Gauntlet guide, found in Anthropic's anthropics/life-sciences repository, and it takes about half a GPU-hour. The user asks Claude to refold the final panel of miniprotein binder designs, together with the control sequences, using the structure predictor that was kept out of the design session. Claude is also asked to add the result to section 1 of the validation dossier as the independent check. Any design that this check disputes is then dropped.